LinkedIn Hiring Pro is a plugin listed in the Claude marketplace. It helps eligible LinkedIn members draft, review, and post one free LinkedIn job from Claude. The offer carries two limits: the member has to be eligible, and the plugin covers a single free job. Its marketplace listing sums it up as "Draft, review, and post one free LinkedIn job from Claude."